**Agents, Environments, Credential vaults, Memory stores, and Webhooks pages (Claude Platform on AWS)**

These five Claude Console pages let Claude Platform on AWS users view and manage Claude Managed Agents resources:

| Page | What it holds |
| --- | --- |
| **Agents** | Agent definitions |
| **Environments** | Cloud sandbox configurations for sessions |
| **Credential vaults** | Credential vaults for session authentication |
| **Memory stores** | Persistent agent memory |
| **Webhooks** | Webhook endpoints |

All five pages are available in the standard Claude Console at `platform.claude.com`.